`write:rbac_groups` is the scope an Enterprise Admin API key must carry to change groups in a Claude Enterprise (claude.ai) organization. It covers creating, renaming and deleting a group, in that order below:

```
POST /v1/organizations/rbac_groups
POST /v1/organizations/rbac_groups/{rbac_group_id}
DELETE /v1/organizations/rbac_groups/{rbac_group_id}
```

Reading groups, including the custom roles attached to each one, is done with `GET` and falls under the separate `read:rbac_groups` scope.